**Can the `ant` CLI hit a regional Claude model on Amazon Bedrock?**

*I like testing prompts from the terminal with `ant messages create`. How do I tell it which AWS region to use for Bedrock, and how do I get US routing?*

Set the region through the `ANTHROPIC_BEDROCK_REGION` environment variable, and pass a model ID with a regional prefix to `--model`. The `us.` prefix picks the US regional endpoint (CRIS) on Bedrock's `bedrock-runtime` endpoint, which routes traffic through that geography:

```bash
ANTHROPIC_BEDROCK_REGION=us-west-2 ant messages create \
  --model us.anthropic.claude-opus-5-6 \
  --max-tokens 1024 \
  --message '{role: user, content: "Hello, world"}'
```

Whatever region you put in the variable needs to be one that the prefix covers, and `us-west-2` qualifies for `us.`. The global version of this command differs only in the model, `global.anthropic.claude-opus-5-6`.